**MCP tool lists and the thinking block check**

An MCP server's tool list matters to the check the API runs when a thinking block comes back, which confirms that the system prompt, tools, and messages before the block are unchanged. If the server's list changes, a Messages API request to Claude Opus 5.6 can fail that check and, by default, receive a "bound to a different conversation" 400 error. For the same reason, migration fixes that touch the system prompt or tools should be applied in new conversations.